**Q: Mods with `claude -p`, the Agent SDK, or Remote Control: are they skipped?**

They aren't skipped in any of the three. A Claude Code mod is a plugin made of event handlers called hooks, and those hooks run under `claude -p` and the Agent SDK. What you lose in those two is the display: nothing the mod draws, such as a pane or a band above the prompt, is shown.

Remote Control works differently. When you drive a session from claude.ai or the mobile app, the hooks run in the session on your machine, and what the mod draws appears in the terminal on that machine. To see a mod's pane during a Remote Control session, look at that terminal.